You run Claude Code with `-p` in an untrusted folder, and the hooks in a project subagent's YAML frontmatter never fire. That is expected behavior. Claude Code holds those hooks back until you have trusted the folder that supplied the agent file, and starting a `-p` session isn't treated as giving that approval. The step that lets them run is accepting the workspace trust dialog for that folder.